A team that wants to embed a Zoom-native meeting experience, or that expects its app to behave like the native Zoom meeting UI, should choose the Meeting SDK. A team designing its own custom video sessions should choose the Video SDK. This split between the two Zoom SDKs appears as both a product-choice check and a selection guardrail in the Video SDK 5-Minute Preflight Runbook, part of the partner-built Zoom plugin in Anthropic's `knowledge-work-plugins` repository.